A marine-weather briefing service runs on Claude Models on Google Cloud (Google managed). Its web tier makes first requests under one identity, and a background worker with different credentials resends refused ones to another model. The worker's retries fail with a 400 error that ends in `this account`, and the developer goes looking for a workspace setting to change.

No such setting exists there. For fallback credit (beta, header `fallback-credit-2026-07-01`), which saves a retry from paying twice to cache a conversation, the token on this platform is bound to the caller identity. Amazon Bedrock works the same way, and neither platform has workspaces. The error is the wrong-organization error, `fallback_credit_token: does not belong to this organization`, which on these two platforms ends with `this account`.

The worker needs to send its retry with the credentials that sent the refused request, within the token's 5 minutes.